**Q: Could someone paste a curl command that makes a user an admin of a Workspace through the Claude API? I just want to try it from my terminal.**

This call to the Claude API's Create Workspace Member endpoint adds a user to a Workspace with the admin role:

```bash
curl https://api.anthropic.com/v1/organizations/workspaces/$WORKSPACE_ID/members \
    -H 'Content-Type: application/json' \
    -H 'anthropic-version: 2026-10-21' \
    -H "Authorization: Bearer $ANTHROPIC_API_KEY" \
    -d '{
          "user_id": "user_01WxYzAbCdEfGhJkMnPqRsTu",
          "workspace_role": "workspace_admin"
        }'
```

Set `WORKSPACE_ID` to the ID of the Workspace and `ANTHROPIC_API_KEY` to your key, and replace the sample `user_id` with the ID of the User you are adding. For another role, change `workspace_role` to `"workspace_developer"`, `"workspace_restricted_developer"` or `"workspace_user"`. The value `workspace_billing` is not accepted here.